Code that repeats a failed plugin create on Claude Platform's Plugins API needs three branches. One adopts the new response, for when the create goes through and the earlier try almost certainly left nothing. Another examines the plugin that already holds the name, for when the reply is `409 plugin_name_taken`. The last returns to ordinary failed-upload handling, such as fixing the cause of a `400` or waiting out `retry-after` on a `429`. Together they cover every reply to a resent Create a plugin call.